**Q: I'm streaming Messages API responses with thinking on. Where do I find how many of my output tokens were thinking? I checked the first few events and saw nothing.**

Look at the last `message_delta` event. Anthropic's Messages API reports the count in the field `usage.output_tokens_details.thinking_tokens`, which tells you how many of the output tokens you were billed for were thinking tokens. When you stream a response, that breakdown arrives only on the final `message_delta` event, so earlier events in the stream won't carry it. Code that logs usage from a streamed Messages API call should wait until the final `message_delta` has arrived and read `usage.output_tokens_details.thinking_tokens` from there.